**Tools for a Claude Agent SDK agent that analyzes and changes code**

When the job is to examine source files and then change them, such as fixing a bug in `utils.py`, a Claude Agent SDK agent can work with three tools: `Read`, `Edit` and `Glob`. This combination covers analyzing and modifying code in both the Python and TypeScript SDKs. If you want the agent's built-in tools held to exactly those three, use the `tools` option, since `allowedTools` grants pre-approval and the agent may still call other tools under your permission mode.